Diego upgraded his chat UI library, and a chart that had worked now draws wrong with no error in sight. His component receives whatever arguments the agent's tool call carried, passed straight through.

The design notes of the copilot-kit-ag-ui quickstart, in the anthropics/claude-quickstarts repository, describe the cause. According to them, CopilotKit's runtime delivers tool arguments in shapes that depend on the version:

- a typed object
- an object with every number stringified
- an object whose nested arrays arrive as JSON strings

Blind-spreading `props.parameters` into a component breaks silently when this wire format shifts. The quickstart's `web/src/viz/renderers.tsx` therefore does two things before mounting a component: it normalizes the structure, and it parses the arguments through coercing zod schemas, which convert values to the expected types. Diego can follow the same order in his renderer.